Pulling context from documents, emails and other connected tools does not require leaving Slack. According to Anthropic's October 1, 2025 announcement, a user working with Claude inside a Slack workspace gets everything they already use in Claude: searching the web, analyzing documents and drawing on connections they set up earlier. The integration that brings these abilities into the Slack workspace is Claude in Slack.